Every Friday, the lone systems administrator at a film post-production house clicks through claude.ai to check how Claude is configured in each project's Slack channel. She would like a script to do it and asks whether her company can get programmatic access.

The tool for this is the Claude Tag API, which manages Claude Tag settings for Slack channels and workspaces. Eligibility comes first: the API is available to Claude Enterprise organizations only. If the studio is not a Claude Enterprise organization, this route is closed to it.

She also needs to plan for its status. The Claude Tag API is in beta, and its beta header value is `experimental-claude-tag-2026-10-21`. Once eligibility is confirmed, her script can look up channels and workspaces by Slack's own IDs and read their settings, which replaces the weekly clicking.